**My MCP server needs an API key. Is it safe to pass it with `--env` when I add the server to Claude Code?**

That depends on the scope. `claude mcp add --env` stores the key in whichever file the scope writes to, and whoever has that file can read it. User scope writes to `~/.claude.json` in your home folder, outside the repository, so the key never gets committed with the project:

```bash
claude mcp add --env ROOMS_API_KEY=YOUR_KEY --scope user rooms -- \
  uvx --from "mcp[cli]==2.4.0" mcp run /path/to/server.py
```

Don't do this with `--scope project`, because the key would land in the shared `.mcp.json`, readable by everyone who clones. There, write `${ROOMS_API_KEY}` in the entry's `env` field, and have each teammate set that environment variable before starting Claude Code.